Building the Claude API's CLI from source has one prerequisite and one possible follow-up step. The prerequisite is a Go toolchain at version 1.26.11 or above. The follow-up concerns `PATH`, which must include `$(go env GOPATH)/bin` because the binary is written there. Both commands below belong to the `go install` method for `ant`, and the second is needed only if the directory is missing from `PATH`:

```bash
go install github.com/anthropics/anthropic-cli/v2/cmd/ant@latest
export PATH="$PATH:$(go env GOPATH)/bin"
```